Scoring a message thread on the Claude API centers on time to first token (TTFT) across the calls that follow a conversation's first, since only those calls can send just their new messages. Failed continues, where the thread could not go on, and retries belong in that figure. Request bytes per call are reported next to it, because byte counts vary far less than seconds do.